Some standalone Claude Design work may stay behind after a move to Claude because of a role or file problem. Once the problem is fixed, a follow-up move picks up the remainder and passes over everything already moved. Hand-rebuilt projects in Claude are left untouched, but their originals come over anyway as separate artifacts. To start this follow-up, go to the Artifacts page and click "Move what's left," either in the banner or in the Claude Design menu.